# Briefing: the closing steps of the competitive-analysis skill

**Subject.** Competitive-analysis is a skill in the market-researcher plugin of anthropics/financial-services, Anthropic's GitHub repository of reference agents and skills for finance work. It directs Claude through ten steps, numbered 0 to 9, to produce a competitive landscape deck. Steps 0 to 7 cover industry-defining metrics, market context, industry economics, the target company profile, competitor mapping, positioning visualization, competitor deep-dives and comparative analysis. Strategic context and synthesis finish the sequence.

**Step 8, strategic context.** Four topics belong here: M&A (merger and acquisition) transactions with their multiples and rationale, partnership trends, capital raising patterns and regulatory developments. The layout for the M&A transaction table is in `references/schemas.md`.

**Step 9, moat ratings.** A moat is a source of lasting competitive advantage. Each competitor is rated Strong, Moderate or Weak on four of them:

| Moat | What to assess |
|---|---|
| Network effects | User/supplier flywheel strength; cross-side vs same-side |
| Switching costs | Technical integration depth, contractual lock-in, behavioral habits |
| Scale economies | Unit cost advantages at volume; minimum efficient scale |
| Intangible assets | Brand, proprietary data, regulatory licenses, patents |

**Step 9, required elements.** The synthesis must state durable advantages, meaning those that are hard to replicate, and map them to the moat categories. It must also state structural vulnerabilities, meaning those that are hard to fix, and set current state against trajectory.

**Conditional element.** Investment contexts add a bull, base and bear scenario table that gives a probability and a key driver for each case. The table is dropped if the user said no during Phase 1, the scoping stage that precedes research.

**Caveat.** The repository states that its agents draft work for review by a qualified professional and do not make investment recommendations.